The inventory system behind a brewery's ordering assistant is offline for an upgrade. A developer wants today's conversations to start without that connection, removes it for the session, and receives a 400 error.

The connection is an MCP server on a Managed Agents agent, and she cleared `mcp_servers` through `agent_with_overrides`, the Claude Platform form that changes an agent's configuration for a single session. That returns 400 when the effective `tools` still contains an `mcp_toolset` referencing one of the agent's servers, and here the inherited tools did. The fix is to override `tools` in the same request to drop those entries, then clear `mcp_servers`. In the Python SDK, `tools_without_mcp` is the agent's tool list minus its `mcp_toolset` entries:

```python
session = client.beta.sessions.create(
    agent={
        "type": "agent_with_overrides",
        "id": agent.id,
        "tools": tools_without_mcp,
        "mcp_servers": [],
    },
    environment_id=environment_id,
)
```

That list must include every tool to keep, since overrides never merge.